**Q: Does letting one chat run forever cost me anything?**

Yes, it draws more heavily on your usage limit. On paid Claude plans with code execution enabled, a feature called automatic context management keeps long conversations going by having Claude summarize earlier messages when the conversation nears the context window limit. Longer conversations that trigger this automatic context management use more of your usage limit.

So if you've kept a single chat with Claude going long enough that it summarizes earlier messages to make room, expect that conversation to consume more of your limit. In most cases the chat can continue indefinitely, but the extra length counts against your usage.